`anthropic.Anthropic().messages.create(...)` is the Python SDK call for both single-turn and multi-turn Messages API requests. The single-turn form passes a model, a `max_tokens` value and one `user` message:

```python
message = anthropic.Anthropic().messages.create(
    model="claude-opus-5-6",
    max_tokens=1024,
    messages=[{"role": "user", "content": "Hello, Claude"}],
)
print(message)
```

For a multi-turn conversation, the call stays the same, and `messages` lists the earlier `user` and `assistant` turns before the new `user` message.